A build engineer runs Claude Code from a shell with a single prompt to get a summary of each repository she inherits. She wants those one-off runs to return sooner, but there is no interactive screen in which to flip a switch first.

Fast mode makes supported models up to 2.5x faster at a higher cost per token. To use `/fast` in non-interactive mode (the `-p` form of the command) outside a cloud session, the session has to start with fast mode in its `--settings` value. This command runs one prompt on Claude Opus 5.5 in fast mode:

```bash
claude -p "Summarize this project" --model claude-opus-5-5 --settings '{"fastMode": true}'
```

If fast mode is toggled afterwards in a session started this way, the change affects that session only.